The program manager at a utility company has finished rebuilding a billing workflow around AI agents and is ready to close the project, since the technology works. Her sponsor asks what could still go wrong. Deloitte's outlook in Anthropic's 2026 State of AI Agents report speaks to that moment. Deloitte forecast that organizations will pivot from exploring agentic AI to scaling it in 2026 by redesigning workflows and entire business units. It said the hybrid human-machine workforce is coming into focus, but that technical deployment is only half the challenge. The deeper risk, in Deloitte's view, is failing to sustain behavior change after workflows are transformed. For the billing project, the open question is whether staff keep working the new way once the redesign is complete.